A status note from the developer of a museum audio-guide generator reads: "Bucket is filling up, so conversation records and review cases are confirmed." A teammate asks what exactly those files are.

They are Sealed Safety Data. When test requests go to a workspace that uses Enterprise Frontier Safeguards (EFS), in beta on Claude Models on Google Cloud (Anthropic managed), the objects that then turn up in the bucket belong to that one category. Seeing them says nothing about whether Transcripts or Safety Cases are arriving.

The note should be narrowed to claim only Sealed Safety Data. For the other two kinds, the developer opens the Workspaces page in the Claude Console, selects the workspace, and checks that **Cases, transcripts** under **Data retention** shows the bucket. If it doesn't, the Anthropic account team should be contacted before real traffic starts.